New hires at a furniture retailer open Claude Desktop on 3P, see the inference provider's name in the sidebar and wonder whether they signed in to the right place. Their admin, Gustavo, can fix that with the string key `deploymentDisplayName` (since version 1.24012.0), the name users see for the organization in places such as the sidebar and announcements. When it is unset, the app shows the inference provider's name, or none. Organizations using the Enterprise Admin Console get it set automatically.

To add a detail such as "European stores", Gustavo uses `deploymentDisplaySubtitle`, an optional string from the same version, 1.24012.0. Its text appears after the display name in the account-menu header. The subtitle is not available in the Admin Console; it can go in an MDM profile, the local configuration file or a bootstrap server's response.